For a university course on conversational design, a lecturer is building a teaching site that dissects real assistant instructions. He wants an authentic example from a shipped product and has been piecing one together from screenshots on forums, unsure whether any of them are genuine.

Anthropic publishes one that he can cite directly. A system prompt is the set of instructions that a model runs with, and the one that Claude Haiku 4.5 uses on claude.ai and the Claude apps is public in the Claude Platform release notes:

https://platform.claude.com/docs/en/release-notes/system-prompts/overview#claude-haiku-4-5

The `#claude-haiku-4-5` fragment points to this model's entry. His caption should state the scope precisely: the text is the prompt for Claude Haiku 4.5 on claude.ai and in the Claude apps.